Interrupted responses are a special case for progress updates on the Claude Messages API. Normally an update is a thinking block that introduces the tool call following it. If a response from a supported model such as Claude Opus 5.5 is cut off, though, its last block can be a progress update that reports the interruption. Anthropic's progress updates reference explains how to continue from that point. The setting that shows update text, `thinking.display` set to `"updates"`, is in beta.